**`api_key_id` in the Usage and Cost Analytics API**

`api_key_id` is the field to group by in the Usage and Cost Analytics API when you want usage for each Developer API key. One use is spotting a leaked key. Unlike totals built from OpenTelemetry spans, this API also counts Claude API requests that have no spans, and it typically does so within 4 hours.